**Questions administrators ask about running a Claude apps gateway**

The Claude apps gateway is the self-hosted service through which Claude Code developers sign in with a corporate identity provider (IdP). These answers cover what signed-in developers experience as the deployment changes.

**Which models does a developer see after signing in?**
The Claude Code model picker shows the models in that developer's `availableModels` allowlist.

**How often does Claude Code pick up managed settings from the gateway?**
Managed settings apply when Claude Code starts, and they refresh hourly after that.

**Where does usage telemetry go?**
It routes to the organization's own collector once the developer has signed in.

**With `ttl_hours: 1` in `gateway.yaml`, must developers log in every hour?**
No. The `ttl_hours` value is the session lifetime, and sessions refresh silently before it expires.

**What happens when someone is deprovisioned in the IdP?**
When a session refresh fails after the deprovisioning, Claude Code prompts that developer to log in again.

**The gateway's TLS certificate is due for renewal. What comes first?**
Publish the new certificate's fingerprint beside the current one before rotating or renewing. Developers then have a value to compare with what `/login` displays.

**Will developers notice the new certificate?**
Yes. Those signed in through `/login` have to run `/login` again and accept the trust prompt after the certificate changes.

**Can anything else appear after they accept it?**
If the gateway policy includes settings that need approval, the developer sees that approval dialog again after accepting the new certificate, so mention it in the renewal announcement.